**Worked Example: Recording a DNA Integrity Number in ASM**

An electrophoresis run on sample B1 yields a trace and a DNA integrity number (DIN) of 9.5. The instrument-data-to-allotrope skill, from the bio-research plugin in Anthropic's anthropics/knowledge-work-plugins repository, converts such results to Allotrope Simple Model (ASM) JSON, and it requires raw measurements and derived values to be kept apart.

*Classify the value.* For electrophoresis, the skill lists DIN/RIN, region concentrations and average sizes as calculated fields. The DIN therefore goes in `calculated-data-aggregate-document`. Only direct instrument readings go in `measurement-document`.

*Link it to its origin.* Traceability is mandatory for every calculated value and is expressed with a `data-source-aggregate-document`:

```json
"calculated-data-aggregate-document": {
  "calculated-data-document": [{
    "calculated-data-identifier": "SAMPLE_B1_DIN_001",
    "calculated-data-name": "DNA integrity number",
    "calculated-result": {"value": 9.5, "unit": "(unitless)"},
    "data-source-aggregate-document": {
      "data-source-document": [{
        "data-source-identifier": "SAMPLE_B1_MEASUREMENT",
        "data-source-feature": "electrophoresis trace"
      }]
    }
  }]
}
```

*Read the entry.* `calculated-data-identifier` and `calculated-data-name` label the derived value, and `calculated-result` holds its value and unit. Inside `data-source-document`, the `data-source-identifier` points to the measurement `SAMPLE_B1_MEASUREMENT`, and `data-source-feature` states that the electrophoresis trace was the input.

*Apply the same treatment elsewhere.* Other instruments have their own common calculated fields. A cell counter's viability % and dilution-adjusted cell density are derived values, as are a spectrophotometer's concentration from absorbance and its 260/280 ratio. Plate readers contribute concentrations from a standard curve and %CV, and qPCR contributes relative quantities and fold change. Each of these belongs in the calculated structure with its own link back to the data it came from.